Not all of Claude's work in Slack happens inside threads; in some channels it works at the top level. Claude Tag does not fold that top-level work into any thread's session, the persistent unit of work bound to each thread. A channel where Claude operates this way carries one additional, distinct session, which is the session for the channel itself.